Anthropic's read, maintenance, media-erasure and verify roles see only part of the contents when they list objects in an Enterprise Frontier Safeguards (EFS) customer-held Amazon S3 bucket. Media-erasure enumerates versions in `media/*`, and verify does so in `verify/*`. Read enumerates both objects (`s3:ListBucket`) and versions (`s3:ListBucketVersions`) in `slab/*`, `media/*` and `slab-manifest/*`. Maintenance adds `inventory/*` to those folders but lists objects only, not versions. The same folders beneath `safeguards-data/` are covered too. The CloudFormation template draws these limits with an `s3:prefix` condition, as on the media-erasure role:

```yaml
Condition:
  StringLike:
    s3:prefix: ["media/*", "safeguards-data/media/*"]
```